**Q: If the client doesn't turn up on the alts platforms, surely Claude should look in Orion, then Envestnet, until it finds them?**

The alts-brief skill in Anthropic's Claude for Financial Advisors plugin forbids that. When tools exist for more than one liquid platform, Claude asks which is the book of record once the alts reads return, whether with a match, `NOTHING FOUND` or a failure, and before any Step 2 (liquid-book) read goes out. If no alts read identified the household, Claude asks using the name as the advisor gave it, and the read sent to the named platform settles identity. Checking one liquid platform after another, guessing, and merging two platforms' liquid figures are all ruled out, because which platform holds the liquid book is the advisor's to say.